**Setting up a new workspace and its API key without leaving AWS**

A developer preparing a new project on Claude Platform on AWS may want another workspace and a key for authentication. Adding, renaming, and archiving workspaces is possible from the **Workspaces** page in the AWS Console. For keys, the Claude Console isn't an option, as its **API keys** page is not available on this platform. Key management lives in the AWS Console at **Claude Platform on AWS → API keys**.